A product manager at a community discussion site wants to show readers short summaries and key passages from long threads. Before pitching it, she looks for evidence that a similar platform has built user-facing features this way with Claude.

Quora is one such case. Anthropic's October 8, 2024 announcement of its Message Batches API, also called the Batches API, featured Quora, a user-based question-and-answer platform, as a customer. According to Anthropic, Quora used the Batches API for summarization and highlight extraction in order to create new end-user features. The API processes large volumes of queries asynchronously at a 50% discount compared with standard calls. Quora's two uses, summarizing and extracting highlights, are the same two she has in mind.